Ahead of a rollout at a regional bank's head office, identity administrator Mei-Lin blocks out an afternoon to register a second login and write instructions telling staff which button to press. She assumes that Claude's combined chat and Cowork product needs its own entry in the identity provider.

She can cancel the afternoon. The new unified Claude experience, available on Enterprise plans and shown in admin settings as Chat and Cowork unified, adds no separate sign-in. Members sign in to Claude as members of their organization.

Her identity settings carry over unchanged: single sign-on (SSO) through SAML or OIDC, SCIM provisioning, and tenant restrictions all apply. If she pilots the experience with a custom role that has Chat and Cowork unified turned on, she can sync role membership through SCIM to add members in waves. The organization-level setting must also be on.